**Will I get a grace period before our Access Transparency log switches to leaf version `0x02`? We're on an old `axt-verify`.**

Don't plan on one. Assume your transparency log (in beta) can start writing a new leaf version at any time once a release that rebuilds it is published, and install that release as soon as it is out.

A leaf version is the fixed set of event fields hashed into the log. Each release of `axt-verify`, Anthropic's open-source verifier, rebuilds only versions defined when it was released. Every release handles `0x01`; `0x02` needs `v0.2.0` or later. Print your release with:

```bash
axt-verify version
```

A new installation gets the newest release.